# Where the data goes: Claude's Office add-ins on Microsoft Foundry

An IT team that deploys Claude for Excel, PowerPoint, Word or Outlook on Microsoft Foundry can map each kind of data to a location. One condition covers every Foundry setup, whether the add-in calls Foundry directly or goes through an LLM gateway: Anthropic's data use terms apply, and Anthropic runs the Claude models as an independent processor for Microsoft. The rest depends on where the deployment is hosted and what the organization configures.

| Data | Condition | Location |
| - | - | - |
| Prompts and completions | Deployment hosted on Azure | Processed by Anthropic on Azure infrastructure |
| Retained content, including content that Anthropic's safety systems flag for Anthropic's review | Deployment hosted on Azure | Stored on Azure infrastructure |
| Operational data with no prompts or completions (safety classifier scores, identifiers, usage and billing data) | Deployment hosted on Azure | Stored on Anthropic's systems outside Azure |
| Prompts and responses | Deployment hosted on Anthropic | Processed on Anthropic's infrastructure |

## Traffic from the add-in itself

Separately from inference, the add-in talks to `pivot.claude.ai` to load its interface and to `claude.ai/api/` to evaluate feature flags. These connections send operational telemetry, for example feature use, error rates and performance timings, and they do not send prompts or Claude's responses. Account details travel over them too when the user belongs to an organization that manages the add-in from the Enterprise Admin Console.

## An audit trail that the organization receives

A custom OpenTelemetry collector routes prompts, tool inputs, tool outputs and document references to the organization's own infrastructure. Its settings are `otlp_endpoint`, `otlp_headers`, `otlp_resource_attributes` and `otlp_attr_max_chars`, and the collector endpoint is subject to CORS requirements.